**The export fails and there is no result to inspect**

Amara runs a recipe-planning tool that displays inside Claude. Her export code checks the outcome of each save, yet sometimes execution never reaches that check and the button seems dead.

Her tool is an MCP App, an MCP server's interactive UI, calling `app.downloadFile` (`@modelcontextprotocol/ext-apps` 1.1.2 or later). The call fails in two ways. A result with `isError: true` covers a refused request, a user's cancellation, a dialog that Claude closed, and a download that couldn't start. For other failures, the promise rejects and no result arrives. Amara needs to catch the error and read its message and `code`:

```ts
try {
  const { isError } = await app.downloadFile({ contents });
} catch (error: any) {
  console.error(error.message, error.code);
}
```

In this TypeScript, `contents` holds her files. The message can include `Invalid params for ui/download-file` or `Request timed out`, and code `-32601` means `Method not found`.